A data engineer, Aiko, is building an internal dashboard that shows who has been granted what kind of visibility into each team's group, and she needs fixed column and cell values. The `group_visibility_updated` activity from the Claude API's Compliance API feed (`GET /v1/compliance/activities`) supplies them. Its `policies` array is the RBAC (role-based access control) group's visibility policy after the update, and each entry pairs two fields:

```json
{ "visibility_type": "view_members", "audience": "members" }
```

`visibility_type` is the visibility facet that the entry grants: `"discover"`, `"share_with"`, `"view_members"` or `"unspecified"`. `audience` says who is granted that facet: `"everyone"`, `"members"`, `"none"` or `"unspecified"`. Aiko makes one column per facet and fills each cell with the audience. Her parser also accepts `"unspecified"`, which can appear in either field.